A backend developer, Amara, wants her Claude chatbot to find articles by meaning and not only by matching words, so she needs each text converted into a vector of numbers called an embedding. The Claude Cookbook tutorial "How to build a RAG system using Claude and MongoDB" (March 2024) does this with VoyageAI, using `voyageai`, the official Python client for VoyageAI's embedding models, and the model `voyage-large-2`.

```python
import voyageai
from google.colab import userdata

vo = voyageai.Client(api_key=userdata.get("VOYAGE_API_KEY"))
```

The key comes from a Google Colab secret named `VOYAGE_API_KEY`. Inside the tutorial's `get_embedding` function, these two lines produce the vector for a string `text`:

```python
embedding = vo.embed(text, model="voyage-large-2", input_type="document")
return embedding.embeddings[0]
```

The call passes `input_type="document"`, and the function hands back the first entry of `embedding.embeddings`.